When termination is left as an afterthought in a shared state system, where agents read and write one store without a coordinator, the system tends either to cycle without end or to halt arbitrarily once an agent's context is full. Anthropic's April 10, 2026 post therefore calls for first-class stopping rules: a time budget, a threshold of no new findings for N cycles, or an agent assigned to judge whether the stored answer is sufficient. These rules target agents that keep answering each other's writes and spend tokens without converging, the pattern's harder failure mode, named reactive loops.